Checking a ledger's payroll expense against what was really paid, not what was planned, requires figures from the payroll that ran. Four month totals serve this purpose in Anthropic's small-business plugin: gross pay, employer taxes, net pay and contractor payments. The rule for the exported close packet reads "Totals only; no per-person data enters the packet". This comparison is Step 5a of the `month-end-prep` skill, and the totals come from Gusto or QuickBooks Payroll.